**Clauses that depend on outside data**

A requirement that gambling advertisers hold a valid gaming license, taken from the synthetic policy in the Claude Cookbook content moderation guide, needs a registry lookup. No operator on an existing field captures it, which is the compiler's first choice, and no derived field judged by a model captures it, which is the second. Having run through both, the compiler takes its third and final option and lists the clause under `uncompilable`, where it is surfaced rather than dropped.